**If I copy something from Claude's public Explore page, do I get the creator's data too? And has Anthropic vetted these things?**

A copy of an artifact (something made by describing it to Claude) taken from the public Explore page doesn't include saved data, and the original still belongs to the person who made it. On vetting, Anthropic said in its December 9, 2026 announcement of Explore, "We haven't verified everything these artifacts do." Its advice is to check what an artifact can access before you connect your accounts.